**`rbac_groups.members.add` and its reverse**

The group ID is the positional argument of `client.beta.organization.rbac_groups.members.add`, and `user_id` is passed by keyword. This Python SDK method makes a Claude Enterprise member part of an RBAC group, such as an incident-responders group. Its result has `user_id` and `rbac_group_id`.

```python
client = anthropic.Anthropic()

member = client.beta.organization.rbac_groups.members.add(
    "rbac_group_01UvWxYzAbCdEfGhIjKlMn", user_id="user_01AbCdEfGh"
)

print(f"user_id: {member.user_id}")
print(f"rbac_group_id: {member.rbac_group_id}")
```

To end the membership, call `DELETE /v1/organizations/rbac_groups/{rbac_group_id}/members/{user_id}`.